**Onboarding conversation: letting Claude Desktop drive Chrome**

A new colleague on a paid plan asked whether Claude could fill out a web form from the Claude Desktop app.

"It can, through the Claude in Chrome extension," her teammate said. "When a chat, task, or session touches a website, Claude can open Google Chrome and click, type, and fill out forms like a person. That works from Chat, Claude Cowork, and Claude Code in the desktop app, and you stay in the same window."

"How do I connect it?"

"Click your initials in the lower left corner and select 'Settings.' Find Claude in Chrome in the list and click 'Configure.' Toggle the connector on, then download and install the extension if you haven't yet."

"So after that it is always on?"

"No. Those steps add Claude in Chrome to the 'Connectors' drop-down in your chats, where it is disabled by default. You enable it manually for every conversation that needs it."

She mentioned that she had heard Cowork could browse without an extension.

"Cowork also has a browser built into the desktop app, with nothing to install. It is rolling out gradually. Which browser Cowork prefers depends on your history: people who already use Claude in Chrome keep it as the preferred one, and everyone else gets the built-in browser by default. You can choose either under Settings > Cowork > Preferred browser."

"Is there anything to watch for?"

"The extension acts directly on websites on your behalf. It is enhanced with Anthropic's safety classifiers, but it is still risky, so review Anthropic's safety guidance for it before you use it."